Going from 20 images to 21 in a Claude API request changes how large each of them may be. At 20 or fewer, the dimension maximum is 8000x8000 px per image. Beyond 20, all images in the request fall under a tighter dimension limit, including the first 20. A developer who crosses that tighter limit can read its current pixel value in the rejection itself, which arrives as an `invalid_request_error` with a message referencing "many-image requests".